**Listing batches with AWS credentials**

Five environment variables feed the curl command that lists Message Batches with AWS credentials: `AWS_REGION`, `AWS_ACCESS_KEY_ID`, `AWS_SECRET_ACCESS_KEY`, `AWS_SESSION_TOKEN` and `ANTHROPIC_AWS_WORKSPACE_ID`.

```bash
curl https://aws-external-anthropic.$AWS_REGION.api.aws/v1/messages/batches \
    -H 'anthropic-version: 2026-10-21' \
    --aws-sigv4 "aws:amz:$AWS_REGION:aws-external-anthropic" \
    --user "$AWS_ACCESS_KEY_ID:$AWS_SECRET_ACCESS_KEY" \
    -H "x-amz-security-token: $AWS_SESSION_TOKEN" \
    -H "anthropic-workspace-id: $ANTHROPIC_AWS_WORKSPACE_ID"
```

The region appears twice, once in the host name and once in the AWS SigV4 signing string. The workspace travels as a header. This is the form that the List Message Batches call takes on Claude Platform on AWS.